Identity, voice, tone, behavioral style and guardrails make up an AI agent persona. Once designed, such a persona can be written either into `.agent` files as Agent Script or into field values in Agentforce Builder. Both the design and the encoding are handled, over four phases run in sequence, by `agentforce-persona-generate`, a skill of the Claude marketplace plugin Agentforce ADLC.